`CLAUDE_CODE_AUTO_MODE_SERVER` is the Claude Code variable that, when set to `0`, opts out of the server-side auto mode classifier on Bedrock, Vertex, Foundry and gateways:

```
CLAUDE_CODE_AUTO_MODE_SERVER=0
```

The server-side classifier became the auto mode default on those platforms in Claude Code 2.1.278. That version also added a row named `Auto mode server` to `/status`, which shows whether the current session's auto mode classifier runs on the server.